**Looking for a missing field on a Claude Tag entry in Rust, Ruby, Java or PHP**

A Rust developer who can't find `match` on a Claude Tag domain entry should use `request_match`, and C# or Go code uses `Match`. In Ruby, the HTTP method list `methods` goes by `http_methods`. Java and PHP agree on `readOnly` for `read_only` but differ on the Bundle's ID: `bundle_id` is `bundleId` in Java and `bundleID` in PHP, while C# and Go write `BundleID`. These names apply to the Claude Tag API, which is in beta and open only to Claude Enterprise organizations.